Federated agent access in Claude Tag works in one direction only: Claude proves who it is to your systems, using a short-lived token signed by Anthropic. It doesn't cover the reverse case, in which your own workloads need to prove who they are to the Claude API. That case belongs to a different feature, Workload Identity Federation on the Claude Developer Platform.